**Claude Academy and the Discord server**

Claude Academy, at academy.claude.com, offers free self-paced courses. One of them is Claude Code 101, found at academy.claude.com/courses/claude-code-101. For help from other people, the Discord server at www.anthropic.com/discord is the community channel, where Claude Code users can find tips and support. These sit alongside the help built into Claude Code itself, which is reached by typing `/help` or asking a "how do I" question.